A biostatistician keeps finding protocols where the aims stated near the front differ slightly from the ones in the analysis plan, and she wants to know how a generated draft is meant to avoid that. Anthropic's clinical-trial-protocol skill (anthropics/healthcare repository) tells Claude to write the Objectives and Endpoints section, about 50 lines, as a table with three columns: Objective, Endpoint and Justification. An endpoint is the measurement used to assess an objective.

The table holds 1 primary row, 2-4 secondary rows and, if applicable, 1-3 exploratory rows. The skill requires that these objectives and endpoints match exactly those in the Synopsis table and in the Statistical Analysis section. The table is written in Step 2, while the Statistical Analysis section (Section 10) is generated later, in Step 4. The README adds that generated protocols do not substitute for professional biostatistician review.